"Connections per subscription" is one of the limits listed in the Zoom plugin's WebSocket guide, found in Anthropic's knowledge-work-plugins repository, and its value is 1. According to the guide, each Zoom WebSocket subscription, identified by the `subscriptionId` in the connection URL, supports a single connection. Opening a new connection on that subscription closes the one that already exists.